**Shared with you** is one of three groups in the Claude skills list on Team and Enterprise plans, next to Personal skills and Organization skills. It holds skills (packaged knowledge and workflows that extend Claude) that colleagues have shared with you. To start using one, find it there and toggle it on. The same toggle turns it off again at any time, and an unwanted skill can be deleted from your list entirely. These skills stay off until you enable them, although on Enterprise plans some arrive already turned on.